**Enforce verdicts** off is the state to use when pausing Inference hooks (Claude Enterprise) for work on your AI security server. Within about a minute all checks stop and nothing more is sent to the server, while requests already in flight complete under the old setting. You keep access to the Inference hooks settings page. Automatic recovery applies only to circuit breaker trips, so enforcement that you switched off yourself stays off until you turn **Enforce verdicts** back on.